**Q: The quiet-customer list from the review-reputation skill in Anthropic's Small Business plugin is ranked by past value, so a small spender always lands near the bottom. Correct?**

Not always, because there is one exception. The quiet-customer list covers people who have stopped ordering at their usual pace, and it is normally ranked by past value. However, the skill tells Claude to put anyone who left a bad review and then went quiet at the top, whatever they spent. The reasoning in the skill's gotchas file is short: "they said what was wrong and left anyway." A low-value customer in that situation would appear above higher spenders.